An engineer at an expense-management vendor belongs to two Anthropic organizations. To save time, he is about to connect the busy Google Cloud project that answers customers all day, expecting to undo the connection if he picks wrong.

That plan is risky when linking projects in Anthropic's Verification Portal for Enterprise Frontier Safeguards (EFS) on Claude models on Google Cloud (Google managed). EFS is the beta (Preview) feature that stores retained prompts and responses in your own bucket. You can't unlink a project yourself, so he should confirm which Anthropic organization he is signed in to before linking.

He should also choose a different project. One that already serves production traffic can have its requests refused during setup. If his other Anthropic organization uses the project he chooses, he needs to ask the account team first.